Claude Sonnet 5 appears in Anthropic's Claude Platform guide "Optimizing for cost and intelligence" with its costs worked out at two rates. Input tokens, the text sent to the model, are counted at $2 USD per million. Output tokens, the text the model generates, are counted at $10 USD per million. An output token thus weighs five times as much as an input token in those figures.